Six hours of steadily rising vibration that never reaches the alarm limit is a bearing on its way to failure, and a check that only watches thresholds will not flag it. Reading the shape of the data (excursions, trends, step changes) catches it. The data comes from the plant historian's high-frequency logs of temperature, vibration, pressure and spindle load, taken over a configurable period ahead of the failure. This approach, summed up as "read shapes, not thresholds," is how the breakdown-diagnosis skill in Anthropic's Claude for Manufacturing plugin treats sensor evidence.